**`evals/results/`**

`evals/results/` is the directory inside a Claude Code plugin where each `claude plugin eval` run writes its output. It sits next to the case directories under `evals/`. After a suite finishes, the `Report:` line in the terminal points to a `report.html` in a timestamped folder there. Add the directory to `.gitignore`, since every run writes to it.